**A 400 error after turning thinking off**

Code that switches thinking to `"disabled"` or `"between_tools"` for some Claude API requests needs to leave one beta setting out of those requests. Both values mean thinking is off, and the API returns a 400 error on every model, Claude Opus 5.6 and Claude Haiku 5.5 included, if the setting is present. The setting selects how to treat thinking blocks whose preceding `system`, `tools`, or messages changed, a condition found by the prefix check. It is `thinking.block_binding.prefix_mismatch_behavior`, from the `thinking-binding-controls-2026-08-01` beta header.